A wedding photographer picked heading styles on his site by which size looked best, and he filled the hidden descriptions of his images with search phrases. He asks whether either habit hurts him.

Both fail on-page checks in the seo-ai-visibility skill's audit checklist, which ships in Anthropic's Small Business plugin. Each page should have exactly one H1, the top-level heading, matching what the page is about. The H2 and H3 subheadings should be nested sensibly, "not chosen for how they look." Image alt text, the written description attached to an image, should describe the image and not be a keyword list.

Two further checks apply to his site. Money pages, the ones that bring in business, should be reachable in two clicks from the homepage. The business name, address and phone number should be consistent across every page.